`file_id` is the unique identifier that the Claude Files API assigns to an uploaded file, and it belongs on the server side of an application. It must never be accepted from end users or other untrusted sources. Files are accessible across the whole workspace, so an ID supplied by one user could point at content that a different user uploaded, and the request would read it. The application itself should record which user owns which file and look up the ID from that record.